A Mac technician at a publishing house notices that `claude-office-snipped-results`, one of the Claude add-in's databases, has disappeared from an editor's Word storage. He worries that the editor's saved chats are now incomplete.

They are intact. In Claude for M365, each saved conversation holds its own copy of that content. What an earlier version of the add-in left in `claude-office-snipped-results` is deleted when the user starts a new chat, deletes all chats, or opens a saved conversation. It is also deleted the first time in a new chat that Claude moves content out of its working context or asks for it back. In Excel, PowerPoint, and Word on macOS, the add-in can remove the whole store when the browser profile runs out of storage quota, making room for conversations. Local storage records the time of its last attempt to delete the store.